To shrink the bill for a home-brewing advice agent, a developer drafts three changes: delete old turns from the conversation, shorten the `system` prompt, and remove unused entries from `tools`. A cheaper model is also on his list.

Each of these Claude API changes calls for reading Anthropic's Preserved thinking page before the diff is proposed. That page states which models run the preserved thinking check and what a failed check does on each model, and it governs which history edits are valid. The trigger covers any cost lever that edits conversation history, `system` or `tools`, and any model switch. Copying a client-side pruning recipe from the cost guide or the cookbook does not cover this, because those recipes do not account for preserved thinking.